Security and observability on the same platform narrow Anthropic's tracing partners to two candidates by their descriptions. A developer sending OpenTelemetry traces from the Claude API or the Anthropic SDK who wants to secure agents as well as observe and evaluate them can look at Splunk. One who wants observability and security powered by AI can look at Datadog. Destinations are not limited to partners: any platform that accepts OTLP, the OpenTelemetry Protocol, is eligible.